An employment lawyer recalls that Anthropic released a legal add-on for Claude some time ago and asks whether anything now fits his specialty more closely. Anthropic launched its initial legal plugin in early 2026. A plugin is an installable package of skills, subagents and connectors for a practice area. The company's later legal plugins expand beyond that first one and are aligned to more specific practice areas, because, as Anthropic's legal industry guide puts it, "Lawyers have different areas of expertise and focus." For him, the guide lists Employment Legal, a jurisdiction-aware plugin that reviews hires and terminations, classifies workers and tracks leave deadlines. Others on the list include Commercial Legal, Corporate Legal and IP Legal.